A startup's technical cofounder has just run a vulnerability scan and needs to decide which problems to handle first. He wants to know where the results went and what they tell him.

Every scan by the Claude Security plugin for Claude Code writes its results into a timestamped `CLAUDE-SECURITY-<timestamp>/` directory in the repository. The file meant for people is `CLAUDE-SECURITY-RESULTS.md`.

For each finding, that report gives the impact, an exploit scenario, the preconditions, a confidence and an outcome-focused recommendation. It also gives a severity of CRITICAL, HIGH, MEDIUM or LOW. The severity is assigned from exploitability and impact, along the lines of the CVSS v4.0 qualitative scale. He can use those ratings, together with the preconditions, to order the work.